Vault and vault credential requests have a dedicated 403 for the case where another organization owns the API key. When such a request comes from a `limited` cloud sandbox in Claude Managed Agents (beta) and fails for that reason, the Claude API's message starts with `The organization that sent this request is not allowed from this sandbox.` The call should be moved out of the sandbox. Adding entries to `allowed_hosts` does not change the result.